**The advisor strategy on the Claude Platform**

The advisor strategy is Anthropic's name for a way of building agents with two Claude models in different roles. Sonnet or Haiku acts as the executor, the model that does the work, and Opus acts as the advisor, the model the executor consults. According to Anthropic, developers who wanted a better balance of intelligence and cost had converged on this pairing, which brings near Opus-level intelligence to agents while keeping costs near Sonnet levels.

The division of labor is strict. The executor runs the task end-to-end: it calls tools, reads the results and iterates toward a solution. When it reaches a decision it can't reasonably solve, it turns to Opus. Opus accesses the shared context and answers in one of three ways, with a plan, a correction or a stop signal, and the executor then resumes. At no point does the advisor call a tool or write output for the user. Its only product is guidance for the executor.

This arrangement inverts a common sub-agent pattern. In that pattern a larger orchestrator model decomposes the work and delegates it to smaller worker models. Under the advisor strategy the smaller, more cost-effective model is the one that drives, and it escalates when it needs to, with no decomposition, no worker pool and no orchestration logic. Frontier-level reasoning is applied only when the executor needs it, and the rest of the run stays at executor-level cost.

On April 9, 2026, Anthropic introduced the advisor tool on the Claude Platform, in beta, with the aim of making the strategy a one-line change in an API call.